# Line by line: the Claude Tag credential delete call in Python

The snippet below removes one credential, a stored secret for an outside service, from a Claude Tag Bundle. It uses the Claude Tag API, which is in beta and limited to Claude Enterprise organizations, and it needs an Enterprise Admin API key with the `write:claude_tag` scope in `ANTHROPIC_API_KEY`.

```python
import anthropic

client = anthropic.Anthropic()

deleted = client.beta.organization.claude_tag.bundles.credentials.delete(
    "apc_01SvpyRQK3nN6eH9uhRA7n1q",
    bundle_id="capp_011CZkZjLP1cWxj5EtMmdgbq",
)

print(deleted.bundle_credential_id)
```

**`.delete(`** has no inverse. Once the call succeeds, the credential can't be restored; it can only be added afresh, and that requires the secret from you. If there's a chance you'll want it back, confirm that you hold your own copy before running this line.

**`"apc_01SvpyRQK3nN6eH9uhRA7n1q"`** is the credential's ID, passed positionally as the first argument. It has to belong to a credential that isn't read-only. Read-only credentials, such as those of a type that the API can't add, show `read_only` as `true`; the API can't delete them, and an admin removes them in claude.ai. All the rest are deleted by ID.

**`bundle_id=`** is a keyword argument that identifies the Bundle. The prefixes help you catch a swap: `apc_` marks the credential and `capp_` marks the Bundle.

**`deleted.bundle_credential_id`** echoes the ID of the credential that was removed. The field's spelling depends on the SDK:

| SDK | Field |
| --- | --- |
| Python | `bundle_credential_id` |
| Java | `bundleCredentialId` |
| PHP | `bundleCredentialID` |
| C#, Go | `BundleCredentialID` |

Java ends the name in `Id`, PHP ends it in `ID`, and C# and Go also capitalize the first letter.